No-bid reasons, the written explanations for declining an opportunity, are called the most valuable column in the pipeline record by the grant-rfp-writer skill in Anthropic's Small Business plugin. That record tracks every opportunity ever touched. The skill's opportunity-sources reference explains that nearly every solicitation recurs annually, so having the reasoning written down makes next year's decision take ninety seconds instead of an evening.